An installed App, plus the right setup in claude.ai, is what Claude Tag looks for in a GitHub organization. For github.com that means Claude's GitHub App and a claude.ai connection for the organization. For GitHub Enterprise it means the host is set up in claude.ai and the organization has that host's App. Passing makes it a connected GitHub organization, a status that suspended installations and personal accounts lack. The term applies to Bundle repositories in the beta Claude Tag API (Claude Enterprise organizations only).